Sahil Lavingia, founder and CEO of Gumroad, envisions a future in which AI empowers human creativity rather than replacing it. Anthropic's Gumroad case study quotes his prediction: "I don't think artists, writers, and engineers will be 'unemployed' by AI. Instead, they'll be promoted to directors, editors, and product managers." He called this an exciting future for humans who enjoy being creative and thoughtful.